The `/webhook` handler in the Zoom plugin's Recording & Transcription guide takes `event` and `payload` from the request body. When `event` equals `recording.completed`, it reads `uuid` and `recording_files` from `payload.object` and loops over the files. It finishes by replying with status 200.

```javascript
app.post('/webhook', async (req, res) => {
  const { event, payload } = req.body;

  if (event === 'recording.completed') {
    const { uuid, recording_files } = payload.object;

    for (const file of recording_files) {
      if (file.file_type === 'MP4') {
        await downloadRecording(file, uuid);
      }
    }
  }

  res.status(200).send();
});
```

Here `downloadRecording` is the guide's helper that saves a video file to disk.